**`kubectl get endpoints kubernetes -n default` in egress gateway setup**

This command prints the addresses and port of a Kubernetes cluster's API endpoint:

```bash
kubectl get endpoints kubernetes -n default
```

When you turn on the egress gateway of self-hosted Claude Managed Agents, the proxy between sandboxes and the internet, the printed addresses go into `egress.gateway.apiServerCIDRs` in `cma-values.yaml`. Check the printed port too. A port other than 443 also requires setting `egress.gateway.apiServerPort`. The exception is a cluster where Amazon VPC CNI enforces network policy, which keeps that setting at `443`.